Heavy asynchronous traffic, such as moderating a large backlog of user-generated content, does not affect the rate limits that apply to an application's Messages API calls. The backlog job has ceilings of its own, though: one on the number of requests still needing processing, and another based on HTTP requests. These two ceilings are the rate limits of the Message Batches API.